Checkout at an online florist is traced step by step, and one step asks Claude to suggest a gift-card message. In the trace viewer, though, the Claude work shows up apart from the order that caused it. The Java code explains why: the step's span is ended first, and Claude is called afterward.

A span is OpenTelemetry's record of one operation, and spans nest. To connect Claude API spans to an application's own traces, the Anthropic Java SDK is called from inside one of the application's spans. Three levels result: the application span contains the SDK span, and the SDK span contains the API span.

```java
Span span = tracer.spanBuilder("suggest_card_message").startSpan();
try (Scope scope = span.makeCurrent()) {
    var message = client.messages().create(params, requestOptions);
} finally {
    span.end();
}
```

Here `tracer` is the shop's own OpenTelemetry tracer, and `requestOptions` is a `RequestOptions` object.